Two surprises in a Slack audit can have one cause. In the first, Claude is on in a channel because a different workspace has it turned on for that same channel. In the second, the named sets of access in force, called Claude Tag Bundles and holding things like connectors and repositories, changed once another workspace got the channel. Both trace back to the channel being shared across Enterprise Grid workspaces, so an auditor using the Claude Tag API (beta, restricted to Claude Enterprise organizations) has to consider the other workspaces too.